A product lead has read about very large ports that other teams completed, and she worries that an assessment of her own small service will simply borrow their numbers.

Anthropic's Claude Code Migration Kit guards against that in its feasibility prompt, `prompts/00-feasibility.md`. The prompt tells Claude to read the kit's README, which defines a six-step process, and to open the report by restating those six steps in one line each. Past that opening index, the README is "your rubric, not your evidence." Claude may cite it only to name the step being applied, never to support a claim about the repository being surveyed. The case-study numbers that the README mentions are not estimates for her repo.

The prompt also tells Claude not to run the kit's other prompts yet.